A backend developer named Tomás writes a nightly job that totals how many security checks his company's Claude organization passes. He wants the totals to stay right if a response one day contains a label that his code has never seen.

The Compliance API's security posture endpoint, `GET /v1/compliance/organizations/{organization_id}/security_posture`, gives every control two related fields. `rating` is the overall result: `descriptive`, `failed`, `not_attested` or `passed`. `status` explains why the control has that rating. More `status` values can be added, so a client should count a control with an unknown `status` by its `rating`. New `rating` values can appear too, and an unknown one is read as not passed.

This Python loop over the parsed JSON response tallies by rating and prints the status as the reason:

```python
from collections import Counter

totals = Counter()
for control in posture["controls"]:
    totals[control["rating"]] += 1
    print(control["id"], control["rating"], control["status"])
```